**Annotated example: quality and runtime columns for a translation eval**

A team is tuning a Claude prompt that translates product manuals, and it reports results with the `hillclimb/v2` format, in which `state.json` feeds the renderer that builds `report.html`. This excerpt declares what is graded and which runtime figures appear.

```json
{
  "metrics": [
    { "id": "terms_ok", "kind": "binary" },
    { "id": "edit_rate", "kind": "float", "scale": 100, "better": "lower" },
    { "id": "fluency", "kind": "judge" }
  ],
  "perf_fields": [
    { "id": "latency_s", "label": "Latency", "unit": "s" },
    { "id": "out_tokens" }
  ]
}
```

`terms_ok` is pass or fail, so its kind is `binary` and the report prints a percentage with n/N. The top of its range is 1 by default, so no `scale` is written.

`edit_rate` is a `float`, displayed as mean±sd. Its raw values run up to 100, and float metrics assume 10 unless told otherwise, which is why `scale` is explicit. Fewer edits are an improvement, so `better` is `"lower"`. That field drives how deltas are coloured, and omitting it means `"higher"`.

`fluency` uses the third kind, `judge`: a float score that carries an `explanation` for each rep (each repeated run of a case). The team's judge scores out of 10, which matches the default for this kind.

Each `perf_fields` entry is a `PerfField`, shaped `{ id: string, label?: string, unit?: string }`. Had the team dropped the array entirely, the renderer would have used its default set: `cost_usd`, `in_tokens`, `out_tokens`, `web_searches`, `tool_calls` and `latency_s`.